**Q: For a mute button in the Zoom Video SDK for Web, I assume the only option is to stop the audio and start it again. Am I missing something?**

You are: muting has its own pair of methods. The Zoom Video SDK for Web starts and stops audio with `stream.startAudio()` and `stream.stopAudio()`, and it mutes and unmutes with `stream.muteAudio()` and `stream.unmuteAudio()`. Each of the four is called with `await`.

```javascript
// Start/stop audio
await stream.startAudio();
await stream.stopAudio();

// Mute/unmute
await stream.muteAudio();
await stream.unmuteAudio();
```

All four belong to the media stream, written `stream` here. You get that object from `client.getMediaStream()`, and it is only available after `client.join()` has completed.